Someone assembling a bookcase asks a furniture-help app on Claude Fable 5.1 about step nine, and the developer wants a hint that disappears afterward. Two attempts fail validation.

The first attempt put `clear_at` on the customer's own message and produced `clear_at is only permitted on role 'system' messages`. The second moved it to a system message but guessed the value `"next_turn"`, which produced `Input should be 'next_user_message' or 'never'`.

Both errors are about the field itself. On the Messages API, `clear_at` belongs only on `role: "system"` messages and accepts two values: `"never"`, the default, or `"next_user_message"`, which makes the message turn-scoped so that it stops rendering once a later user message exists.

```json
{
  "role": "system",
  "clear_at": "next_user_message",
  "content": "Step nine needs two people. Mention that first."
}
```

The feature is in beta; without the `mid-conversation-system-clear-at-2026-08-21` header, a third error appears: `Extra inputs are not permitted`.